A trade journalist writing about how companies pick AI suppliers wants an on-record comment from someone who ran a real comparison. Julian Wiffen, Chief of AI and Data Science at Matillion, gave one in Anthropic's case study on the data integration company. "The decision to choose Claude was entirely data-driven," he said. "We tested multiple models side by side, and Claude consistently delivered the best results for both accuracy and reliability." The statement describes Matillion's own testing, which ran for 18 months across multiple model providers, and it names no particular model version. The journalist can attribute the quotation to Wiffen with his title and note that it appears in a case study published by Anthropic.